**Q: We run on Claude Platform on AWS. Can I reuse the bearer-token curl for api.anthropic.com to list telemetry destinations?**

The AWS version of List Telemetry Destinations looks different. On Claude Platform on AWS, you call a regional host, sign the request with SigV4 (AWS request signing, done by curl's `--aws-sigv4` option) using your AWS credentials, and add an `anthropic-workspace-id` header:

```bash
curl https://aws-external-anthropic.$AWS_REGION.api.aws/v1/organizations/telemetry_destinations \
    -H 'anthropic-version: 2026-10-21' \
    --aws-sigv4 "aws:amz:$AWS_REGION:aws-external-anthropic" \
    --user "$AWS_ACCESS_KEY_ID:$AWS_SECRET_ACCESS_KEY" \
    -H "x-amz-security-token: $AWS_SESSION_TOKEN" \
    -H "anthropic-workspace-id: $ANTHROPIC_AWS_WORKSPACE_ID"
```

The path, `/v1/organizations/telemetry_destinations`, stays the same. `$AWS_REGION` appears in both the hostname and the signing string, the access key pair goes in `--user`, and the session token goes in `x-amz-security-token`.